**A litigation platform built on Claude**

Anthropic's Claude for legal teams page quotes a user who built a litigation platform on Claude with virtually no coding background, because it was needed for a real trial. The user said the breakthrough was treating Claude like a member of the case team and onboarding it with chronology, key excerpts and themes, the way one would onboard a partner joining mid-case.